Fourteen tools, sorted by name prefix, fall into six groups. Four begin with get: `get_records`, `get_activity_types_config`, `get_object_metadata` and `get_picklist_values`. Three begin with fetch: `fetch_timeline_activity_list`, `fetch_cta_list` and `fetch_success_plan_list`. Another three begin with resolve: `resolve_user`, `resolve_company` and `resolve_relationship`. Two begin with manage: `manage_cockpit_actions` and `manage_success_plan_actions`. The last two are `create_timeline_activity` and `run_query`. All 14 appear on the Claude marketplace listing for Gainsight (CS).